By breakfast, the agent reconciling a bookstore chain's stock counts had stopped making progress. It was started at closing time, nobody had spoken to it since, and the developer's plan is a script that discards the stalled job and begins again from the first shelf.

Starting over is unnecessary. The job is a Managed Agents session on Claude Platform on AWS, the Anthropic-operated service with AWS authentication and billing. On this platform a session can run autonomously, with no user events arriving, for at most 6 hours before it needs reauthentication. To continue it, send the session a user-role event. No special kind is required, because any user-role event works; a plain "please carry on" from the user side is enough.

The developer can rewrite the restart script so that it sends such an event to the existing session when an overnight run reaches the 6-hour limit.